Before moving a used-car buying assistant to Claude Opus 5.6, its developer has a worry. The assistant reasons with thinking enabled and calls listing-search tools, and then the shopper types something like "what about a hatchback?" Will that typed message wipe out the cached conversation?

On Claude Opus 5.6 it won't. Thinking blocks from previous turns are preserved by default, so sending a regular user message (one that isn't a tool result) with thinking enabled leaves the Claude API's messages cache valid.

The same holds for Claude Fable 5, Fable 5.1, Fable 5.2, Mythos 5, Mythos 5.1, Mythos 5.2, Mythos Preview, Opus 4.5 and later, Sonnet 4.6 and later, and Haiku 5.5. Earlier Opus and Sonnet models, and Haiku through 4.5, strip those blocks instead. Turning thinking on or off between requests remains a separate invalidator of the messages cache on every model.